The policy-monitor skill in the privacy-legal plugin (GitHub repository anthropics/claude-for-legal) drafts suggested wording for gaps between a privacy policy and practice, and it gives Claude a placement rule for that wording. Claude is always to say which section of the policy the text should be added to. If the right section doesn't exist, Claude is to say so and suggest creating it.